**What the request after `pause_turn` should end with**

`pause_turn` is a Claude API `stop_reason`, and when it arrives while a server tool is waiting to run, the next request should finish with the paused response as an `assistant` message. No user message follows it. Adding one keeps the waiting tool from running and produces the error `was found without a corresponding ... block`. Remove the added user message to fix the request.